**Q: Just confirming before our team tries it: the privilege log tool in claude-for-legal doesn't actually turn documents over or hold them back, right? That stays with us?**

Right. The privilege-log-review skill in Anthropic's claude-for-legal litigation-legal plugin says it does not produce or withhold documents. It divides the roles in its own words: "It advises; attorney decides; attorney acts." What Claude delivers is a reviewed log with each entry sorted as privileged, privileged and flagged, or recommended for removal of the designation. For a mixed-purpose document that is part legal and part business, for example, the skill keeps the designation and flags it, leaving the attorney to choose among partial redaction, full withholding, or production.